Timestamps, addresses, and identifiers in Claude's JSON output can be described with a string format. Time values have `date`, `time`, `date-time`, and `duration`. Addresses have `email`, `hostname`, `uri`, `ipv4`, and `ipv6`, and identifiers have `uuid`.

```json
{ "type": "string", "format": "uuid" }
```

Those ten are the string formats that Claude structured outputs support, for JSON outputs and strict tool use alike. Certain rules of the feature are different on Claude 5.5 and earlier models.